**Q: What's in `agents/daily-brief/`? Am I right that it's six files, one per resource?**

Yes. In the Daily brief quickstart from the anthropics/claude-quickstarts repository, `agents/daily-brief/` holds six resource files, and the `ant apply` command reconciles them on Claude Managed Agents. They define an agent, an environment, two memory stores, a vault and a deployment.

The count reaches six because there are two memory stores: a preferences store that the agent can only read, and a state store that it reads and writes. The vault holds the Slack and GitHub credentials, the environment is the agent's sandbox, and the deployment carries the cron schedule that starts each run.